**First-page checklist in fsi-strip-profile**

The fsi-strip-profile skill, from the investment-banking plugin in Anthropic's anthropics/financial-services repository, ends with a quality checklist, and four of its items apply to a strip profile's first page. The page needs a title section giving the company name, ticker and industry. Exactly 4 equal quadrants must sit below that title. Text must be all bullets with no paragraphs, each bullet 1 line at most. Financials go in a table or a chart, but not both.